**Q: Some Claude thinking blocks only work "in the same account." What is an account when we call Claude through several clouds?**

The definition depends on the platform:

- Your organization is the account on the Claude API, Claude Platform on AWS, Claude Models on Google Cloud (Anthropic managed), and Microsoft Foundry.
- Your AWS account is the account on Amazon Bedrock.
- Your Google Cloud project is the account on Claude Models on Google Cloud (Google managed).

This matters for thinking blocks from Claude Fable 5.2, Claude Mythos 5.2, Claude Opus 5.6, Claude Sonnet 5.6, Claude Sonnet 5.5, and Claude Haiku 5.5, which work only in the account that produced them or a linked one. In any other account, the API drops them unbilled and the request doesn't fail.